**Q: Our team built up a lot of Claude projects before the redesign. Those still work, right?**

Yes. Before the redesign reached Team and Enterprise plans in beta on November 30, 2026, Claude projects were folders that grouped chats with files and instructions, and the member started each chat. Those existing projects are now called classic projects, and they keep working as they did before. Members can still create classic projects, too. Both kinds, the classic ones and the redesigned ones in which Claude runs work in parallel threads from one main chat, appear together in a single list.